**Can we stop employees from signing in to personal Claude accounts while they're on the office network?**

Yes. Tenant Restrictions is the Claude feature built for this. It lets IT administrators enforce access control at the network level, so that people on a corporate network can only reach approved organizational accounts. Personal accounts are shut out because they aren't among the approved organizations.

Tenant Restrictions are available to members of Enterprise plans and to Console organizations. The restriction isn't limited to chat: it also applies to artifacts, including Claude Docs. Because it operates on the network, the control affects users connecting through the corporate network where it has been configured.